An infrastructure architect is sketching a background coding agent for her company and expects to need a complicated design. She looks for how a large company assembled one.

Spotify's agent, Honk, is "fairly simple" architecturally, according to Niklas Gustavsson, Spotify's Chief Architect and VP of Engineering, speaking on Office Hours with Boris Cherny. It is the Claude Agent SDK running in a Kubernetes pod, with access to a set of tools.

Tool access changed between versions. Before V2, the tools were predefined: an allowlisted set that Spotify trusted to give to the agent. Now users can add their own tools, so the agent can use any of Spotify's internal tools. Gustavsson named running verification, such as CI builds, as one of the most important tools Honk has.